Key rotation for the Claude Compliance API replaces a Compliance Access Key or Console Admin API key without an outage. It has four steps:

1. Create a new key with the same scopes.
2. Update the integration to use the new key.
3. Verify that the integration succeeds with it.
4. Delete the old key.

A replacement Console Admin API key also receives the scopes for Safety Cases if it is created while the Safety Cases API is available.